**Got `HTTP 401 Unauthorized` from the tunnel client on our Claude Enterprise MCP tunnel. I think I stored the setup token where the connect token belongs. What now, and should I kill the setup token straight away?**

Look at the token's status on the tunnel's page in claude.ai, which an Owner opens from **Organization settings > Tunnels**. Then replace the connect token.

A setup token, or any other kind of key stored there by mistake, remains valid, so it does need revoking. Before you do that, check whether anything else relies on it, because revoking the key cuts off every other use too. Once you've checked, revoke it.